After a successful pilot with one AI agent, an operations director at a payments company faces a different question: where do agents get deployed and operated once there are many of them? Among the offerings listed in Anthropic's financial services guide to building autonomous AI agents, the one aimed at this stage is Amazon Bedrock AgentCore. The guide describes AgentCore as IaaS (infrastructure as a service) for deploying and operating agents at scale. It appears as one of four services and solutions that support agentic development on AWS. The other three are Anthropic's Financial Analysis Solution (FAS), the Model Context Protocol (MCP) and the Strands Agents SDK. AgentCore is the only one of the four whose stated purpose is deployment and operation at scale, which is the director's concern.